The Android reference map is a file in the video-sdk skill of the partner-built Zoom plugin for Claude, kept in Anthropic's knowledge-work-plugins GitHub repository. It names five areas of the Zoom Video SDK for Android API to focus on:

- Session lifecycle and join context
- Audio/video helpers
- Participant/user helpers
- Share/chat/command channels
- Raw data interfaces and delegates

Its path in the repository is `partner-built/zoom-plugin/skills/video-sdk/android/references/android-reference-map.md`.